A librarian digitizing a large catalogue imagines one lead agent directing forty helpers at once, each with assistants of its own. Her volunteer developer checks whether that structure is possible.

Claude Managed Agents multi-agent sessions, where a coordinator delegates to agents in separate threads, have three limits. Depth is 1 only, so helpers cannot have their own helpers. The roster holds at most 20 unique agents. At most 25 threads run concurrently, so forty at once is out.

There is still room to work in parallel. The coordinator may call multiple copies of one agent, so a single cataloguing agent in the roster can fill many threads. Consultation threads for an advisor, the model the primary thread asks for guidance, don't count toward the 25. Archiving an idle thread frees a slot under the cap.